**Test-based graders: leniency**

A test-based grader scores an eval output by running tests against it, for instance unit tests on code that a Claude application produced. Such a grader is too lenient when its tests are not thorough enough to catch wrong answers. The check is direct: write an answer that is deliberately wrong but plausible, pass it to the grader, and confirm that it fails.